**Questions and Answers on the Deel Plugin for Claude**

*What is the Deel plugin, and where is it found?*
It is an entry in the plugins area of the Claude marketplace. It connects Claude to a person's Deel account so that they can act across their global workforce. The tagline is "Manage your global workforce, right in Claude."

*Which tools deal with time-off?*
Time-off is handled with `create_time_off_request` and `cancel_time_off_request`. As the names indicate, one makes a request and the other cancels one.

*Are there tools for workflows?*
Yes. The plugin includes `add_workflow_trigger` and `add_workflow_actions`, which are named for adding a trigger and adding actions to a workflow.

*What does the plugin offer for analytics?*
Its analytics tools include `create_analytics_tile` and `get_analytics_metadata_by_entity_name`. The first name begins with a verb for making something, and the second with a verb for retrieving something.

*Which tool names refer to the organization or its people?*
For the organization there is `get_current_organization`. For people data there is `get_custom_field_from_people_by_id`, whose name indicates a custom field looked up by ID.

*Is there a tool concerning access?*
The plugin includes `create_worker_access_token`, named for creating an access token for a worker.

*Do the tool names follow a pattern?*
Each name above opens with a verb (`create`, `cancel`, `add` or `get`), continues with the thing acted on, and joins its lowercase words with underscores.